Code Review changed its focus in Claude Code 2.1.353. It stopped looking for errors that a compiler or type checker would catch, so its comments concentrate on bugs that show up when the code runs. The cost CSV in Code Review admin settings also gained a "Pull request" choice. It gives one row for each pull request reviewed in the chosen dates, with that pull request's review count and cost.